A scheduling coordinator at a security-guard company keeps her staff, shifts and client sites in Celayix. She spends part of each morning clicking through screens to answer small questions from managers, and she would rather ask those questions in a chat with an AI model.

The Celayix plugin in the Claude marketplace is built for this. It is made by Celayix and lets users query Celayix workforce management data directly from the LLM, the large language model they are chatting with. The data it covers is employees, shifts, customers, sites, services, time off and qualifications. When a manager asks about next week's shifts or an employee's qualifications, she can put the question to the model. To set it up, she opens the Celayix listing in the Claude marketplace and chooses "Add to Claude".